Code that sends raw HTTP requests to the Claude API, with no Anthropic SDK involved, has no package to upgrade when moving from `2023-06-01` to `2026-10-21`. It names the version itself on the request. The place for that value is the `anthropic-version` header, shown here beside the API key and content type headers on a call to `/v1/messages`:

```bash
curl https://api.anthropic.com/v1/messages \
  -H "x-api-key: $ANTHROPIC_API_KEY" \
  -H "anthropic-version: 2026-10-21" \
  -H "content-type: application/json" \
  -d '{"model": "claude-opus-5-6", "max_tokens": 1024, "messages": [{"role": "user", "content": "Hello, Claude"}]}'
```